A volunteer coordinator at an animal shelter has been asked to speak at a town meeting next week. She already uses Claude to draft emails, and she wonders whether something can be added to it that turns her ideas into slides. The meeting organizer wants a PowerPoint file.

SlidesGPT fits both needs. It is a plugin listed in the Claude marketplace, and its listing sums it up in one line: "Make presentations and slides, export to PowerPoint". The plugin generates presentations with AI, which covers the slides, and it exports the result to PowerPoint, which covers the organizer's request.

To get it, she opens the listing at https://claude.com/marketplace/plugins/slidesgpt and selects "Add to Claude". That link opens in a new tab.